**Two timing surprises when streaming a thread in C#**

C# developers using Claude's beta message threads (header `message-threads-2026-08-12`) should expect two behaviors. The first concerns sending: starting a streamed turn doesn't contact the API until the stream is being read. The second concerns results: following a refusal, the property that normally has the finished response still shows the earlier turn's reply, and on an opening turn it shows nothing. Watch the stream's events to catch the refusal. The method in question is `thread.SendStreaming(...)`, and the property is `thread.LastMessage`.